**We go to production Friday morning. Can I make the key, review, and access-logging changes Thursday night and verify them straight away?**

An immediate check can be too early, because settings around Enterprise Frontier Safeguards (EFS, in beta) take time to apply:

- **Customer-managed key** (an encryption key in your own key management service): up to a day to take effect on a workspace that already serves traffic.
- **Anthropic Human Review** (review of monitoring findings by a small, specialized Anthropic team): up to 2 hours for a change to apply.
- **Access Transparency** (the record of Anthropic personnel accessing your data): starts recording within 2 hours after it turns on.

If the workspace is already serving requests, a key attached Thursday night might not be in effect on Friday morning. Attach it at least a day ahead, and remember that attaching a key is permanent.